Tomás builds tooling for a publishing house and is writing a check that runs before editors hand a job to an agent. He needs to know whether that agent is permitted to kick off workflow runs.

`BetaManagedAgentsSessionMultiagentWorkflows`, part of the Claude Managed Agents beta Sessions API, records exactly this: whether the agent can start workflow runs. It is a union of two objects. When `type` is `"enabled"`, the object is `BetaManagedAgentsSessionMultiagentWorkflowsEnabled` and the agent can start workflow runs. When `type` is `"disabled"`, the object is `BetaManagedAgentsMultiagentWorkflowsDisabled` and the agent cannot start them:

```json
{"type": "disabled"}
```

Tomás branches on `type`. He keeps this check separate from the subagents setting, `BetaManagedAgentsSessionMultiagentSubagents`, which answers a different question: whether the agent can spawn session threads.